**What `write:project_tags` exposes**

`write:project_tags` is an Admin API key scope for project tags, a beta feature of the Claude Admin API. A key that has only this scope can still see a project's tags. The reason is that every request that sets or removes tags returns all of the project's tags, and the key makes exactly that request:

```
POST https://api.anthropic.com/v1/organizations/apps/projects/{claude_project_id}/tags
```